**Adding the `autoMode` block to an existing managed source**

The `autoMode` block holds Claude Code's rules for the Auto mode safety classifier. If a Claude Desktop on 3P device already has a Claude Code managed-settings file, profile, or `HKLM` registry policy, add the block to that existing source. By default, Claude Code reads most keys from one managed source, so a second source is either ignored or hides the first.